The standing-mode guide of the crm-autopilot skill, which covers the skill's scheduled CRM sweep in Anthropic's small-business plugin, comments on two of the fields that Claude extracts from a sales call transcript. It says the objection, meaning what the customer pushed back on, is often the most useful field. It also says that anyone named who wasn't on the call is usually a decision-maker.